Livestorm has a plugin listing in the Claude marketplace, found at claude.com/marketplace/plugins/livestorm. The listing's tagline reads "Manage and analyze your webinars from Claude". With the plugin added to Claude, a user can manage three kinds of Livestorm objects without leaving the conversation: events, sessions and attendees. The page offers an "Add to Claude" link for installing it.